**Q: Where do screen width and height go in the tool definition for Claude's computer toolset? And what `name` should I give it?**

Neither goes anywhere. The computer toolset, the current request shape for computer use on the Claude API, is declared with no `name` and no display dimensions. One entry in `tools` is the whole declaration:

```json
{"tools": [{"type": "computer_toolset_20260801"}]}
```

The toolset is generally available (GA), so you send no beta header either, though support depends on the model and platform.

The fields you have in mind come from the earlier `computer_20251124` tool, which took `name: "computer"`, `display_width_px` and `display_height_px` under the beta `computer-use-2025-11-24`. With the toolset, Claude's coordinates refer to the pixel space of the full screenshots your application returns.